`usage.iterations` is the record of each attempt in a response from server-side fallback, the beta Claude API feature that retries a refused request on another model. The top-level `usage` counts are narrower: they describe only the attempt that produced the returned message. Tokens from different models are never added together there, so a declined attempt's tokens must be read from `usage.iterations`.